**The NCR template used by `ncr-writeup`**

The `ncr-writeup` skill in Claude for Manufacturing writes the nonconformance report (NCR) in the plant's or the customer's controlled template, which is captured during the `onboarding` skill. The document covers identification, the requirement cited, the condition found with measurements, the affected quantity with its reasoning, and the disposition-pending flag. A controlled document is never house-styled, because an NCR has a contractual shape and restyling it would make it wrong.